Ines develops internal tools at an organization whose Primary Owner has applied the HIPAA configuration to Claude Code (local mode) and Cowork (local mode). She has a formatting workflow she uses in Claude chat, and she has been pasting its instructions by hand into her coding sessions.

The pasting can stop once an Owner turns Skills back on. The HIPAA configuration switches Skills off, and an Owner re-enables it in the "Policy" tab of Organization settings > Plugins & skills. With Skills on, any skill that Ines turns on in Claude is also available in her Cowork sessions and her Code tab sessions.

There is a limit she and the Owner should both know before relying on it: skills are available under this configuration, but they are not covered under the organization's BAA.